Dana's first attempt at an AI-assisted contract review produced a long issues list full of trivia, with no way to tell where any finding came from. The partner handed it back.

Three choices in a Claude Cowork data room diligence prompt address this. First, she tells Claude to categorize each document by type before extracting anything, so extraction runs only on the material contracts and the issues list isn't buried in noise. Second, she names the provisions she wants: change-of-control, assignment, and consent. These are the deal-triggering terms, and naming them makes the index actionable instead of exhaustive. Third, she requires a citation to the document and section for every entry. The deal team can then click through and verify each finding before it goes into the summary.